A technology journalist has a messy notes file. One line holds an arXiv ID, another a DOI, and a third a link to OpenReview. She also wants to find out which labs work on the subject of her story, and for that she has no identifier at all.

The Lacuna Research connector on the Claude marketplace handles both cases. When she knows exactly which paper she wants, Claude can look it up by arXiv ID, DOI or OpenReview link, so all three entries in her notes are usable as they stand. When she has only a name or a subject, Claude can search across five kinds of things: papers, authors, venues, institutions and research directions. She adds the connector, pastes each identifier into the conversation, and asks for a search on her topic. The connector's tools include `get_paper` and `search_lacuna`.